**Which kinds of jobs are worth moving to batch processing? And does that include our Managed Agents sessions?**

Unattended agent work on the Claude API is the fit: evaluation runs, backfills and scheduled jobs. For that work, batch processing is the second-largest free cost lever after prompt caching, where "free" means it lowers what you pay without lowering output quality. It takes 50% off every token in the request.

Managed Agents sessions are excluded, as batch processing is not available for them. Two other limits shape what qualifies. Results arrive asynchronously within 24 hours, so user-facing work should stay synchronous. Batch requests are also single-shot, with no tool loop in the middle.